**Text arrived first, yet it goes last**

Arrival time doesn't decide position. Say the user typed a follow-up, and a moment later a test job and a build job both finished, each answered earlier with `status: "running"`. When you assemble the next `user` message for the Claude Messages API, put the two job outcomes at the front, in whichever sequence suits you, and the user's text behind them. Those outcomes are late results, the delayed `tool_result` blocks of async tools, and they obey the results-before-text rule that governs all `user` messages.